**Q: There's a `Verified` column in my `/tabular-review` workbook from the corporate-legal plugin. Claude ticks that once it has checked its own quotes, right?**

No, it is meant for a person. The `/tabular-review` skill in Anthropic's claude-for-legal repository adds a `Verified` column for each data column and leaves it blank by default, and the reviewer marks it. This verify/flag pattern makes the table auditable, since the deal team can see at a glance which cells a human has actually checked. The same workbook also includes a `_schema` sheet listing the column definitions, which makes the file self-documenting for anyone who opens it.